**Q: I'm new to our security team, and someone mentioned Claude Security in a meeting. I assumed it just gives you a list of vulnerabilities and leaves the fixing to you. Is that how it works?**

No, it also proposes the fix. According to Anthropic's announcement of April 30, 2026, Claude Security scans your codebases for vulnerabilities and then drafts targeted patches for what it finds. Each finding therefore reaches your team with a proposed fix alongside it. The patch is a draft, offered for your team to review. As of that date, Claude Security was in public beta and open to all Claude Enterprise customers.